# Choosing an output from the Claude Desktop on 3P configuration window

After you build a third-party inference configuration in Claude Desktop's in-app configuration window, the right next step depends on where the settings must end up.

**Are you evaluating or piloting on this machine?** Click **Apply Changes**. It saves the configuration to this device alone and relaunches the app into it. For a fleet, open the **Export** menu instead and distribute the result with MDM or a bootstrap server.

**Do you manage Macs?** Export the `.mobileconfig` profile for Jamf or any other macOS MDM. If you build profiles in an editor such as iMazing Profile Editor or ProfileCreator, export the Profile Manifest (`.plist`). It is a schema-only template, so you enter the values in the editor to produce the profile that your MDM installs.

**Do you manage Windows devices?** The `.reg` policy file works with Intune, Group Policy, or any Windows MDM. The ADMX template (`.zip`) suits Intune or Group Policy and is also schema-only, with values entered in the management console.

**Is the target Linux, a bootstrap server, the Enterprise Admin Console, or a device with no MDM?** Export **JSON config**. That one file can be the Linux configuration file, the response body that a bootstrap server returns, an import for the Enterprise Admin Console, or the file a user loads through **Import configuration…**. Your API key appears in it as plain text, so handle the file as you would handle the key.

**Does the network team need something?** Give them the Firewall allowlist (`.txt`) from the same menu.